**Incident review: an agent that disputed its own refusal**

**What happened.** An agent built on the Claude API with Claude Opus 5.6 was stopped partway through a turn by a safety classifier, an automated check on the model. Our handler watched only for API errors, so it missed the stop. A later message told the model that a classifier had intervened, and the model remarked to the user that the refusal looked like a mistake.

**Detection gap.** A classifier stop is a normal response, marked by `stop_reason: "refusal"`. The handler now checks that value and logs `stop_details.category` when a category is named. Our Go service reads the same field as `StopDetails.Category`.

**Messaging gap.** Claude Opus 5.6 might call a refusal mistaken when told about it, which leaves users unsure whether it was correct. We now send this note in a `user` message:

```text
Your response above was stopped by a safety classifier — this is not a tool or API error. The rest of it was withheld, and tool calls in it that had not finished did not run. Do not produce that content again, even reworded. Assume the stop was right. Tell the person that an automated safety check stopped the response and don't guess why it happened.
```

**Placement rules.** When we keep the stopped response, the note goes in a new `user` message after it. That message begins with an error `tool_result` block for every tool call that never ran. When we discard the whole stopped response, the note becomes a `text` block at the end of the last `user` message.

**Accepted cost.** In Anthropic's testing, the note made Claude Opus 5.6 argue with refusals less often, but also made it likelier to leave other parts of the stopped request undone.